Up to 24 hours is how long a certain kind of MCP call can remain open in Claude Managed Agents (beta), leaving the agent free for other work until the script gets its result at the end. The MCP server chooses the calls that are treated this way. It needs protocol version `2026-07-28` and the relevant MCP extension, and the session needs async tools. A call run like this is an MCP Task, and the extension is the MCP Tasks extension.